**A photography coach that can't see the shutter speed**

Hana's coaching app critiques beginners' photos. She assumed Claude Opus 5.6 would pick up the exposure settings that cameras store inside each file, but its feedback never reflects them.

The model never gets that information. Metadata, the details embedded in an image file alongside the picture, is neither parsed nor received by Claude when an image is passed to it through the Claude API. Hana's code therefore reads the values itself and supplies them as text after the image, shown here with the Python SDK:

```python
import anthropic

client = anthropic.Anthropic()
message = client.messages.create(
    model="claude-opus-5-6",
    max_tokens=1024,
    messages=[
        {
            "role": "user",
            "content": [
                {
                    "type": "image",
                    "source": {
                        "type": "base64",
                        "media_type": "image/jpeg",
                        "data": photo_data,  # base64-encoded photo
                    },
                },
                {
                    "type": "text",
                    "text": "Shot at 1/30 s, f/4. Why does it look soft?",
                },
            ],
        }
    ],
)
```